**Access granted on the Azure side, "I've granted access" clicked. What's left?**

Only verification remains in Anthropic's Verification Portal. Finish in this order:

1. Click **Verify**.
2. Wait until the portal reports that the account is linked.
3. Work through any further prompts that it shows.
4. Click **Done**.

The same closing sequence applies to an AWS account or a Google Cloud project, though for those two the portal can first ask what the account is used for. Go back to the browser where you clicked **I've granted access**, because the attempt is saved only there. After **Done**, the subscription's page opens, and its status should read **Linked**.